**Q: I was poking around the Diversion plugin for Claude Code and noticed something called ask-analyst. When is that supposed to come into play?**

The Diversion plugin includes ask-analyst for two kinds of request. The first is anything that requires reading the AI conversations captured for Diversion commits, such as a question about why a given commit was made. The second is a general question about repository files that benefits from blame plus linked-trajectory analysis. Blame is the tracing of a file's contents back to the commits responsible.

A separate component, ask-analyst-git, is the Git-workspace counterpart of ask-analyst. It covers conversations captured for commits in a `.git/` repository that is continuously synced to Diversion.